**Q: Trimming my prompt saved 1 second and prefetching data saved 2, each tested separately on the Claude API. So together that's 3 seconds, right?**

You can't assume so, because the effects of latency changes don't simply add up. Testing each one alone against the current setup was the correct first step. The second step is to take the changes that helped and test them together, which gives you the combined figure by measurement.

That two-step method suits a handful of changes. When many levers compete, or when model choice and effort are among them, a search over configurations is the better fit. Whichever way you go, the combined setup still has to hold quality on your eval before it counts as a win.